The **Test users** list of an OAuth app matters when **Who can link**, on the app's **Settings** tab in the Claude Console, reads **Test users only**. Before you deploy a test of sign-up from your connector (Signing in with Claude beta), add the test account's email address to that list. Also show the Claude sign-in button only to test users, for example by checking a cookie, and confirm that your login page recognizes the tester's browser. An ungated button appears to every visitor and fails for those who aren't testers.